Placing students into Below, At and Above groups for a math lesson takes little space on the teacher's plan: a signal of no more than 15 words for each tier, followed by a single sentence on where the placement evidence came from, for instance "Placed based on prior exit ticket on [standard]". A closing line reminds the teacher that groups can be revised after the formative check. The `k12-lesson-differentiation` skill's math reference, in anthropics/k12-teacher-skills, prescribes this content for the Flexible Grouping section.